**Q: My sister's birthday is coming up and I'd love to buy her a few months of Claude. Where do I go to do that?**

You can't do that right now. Claude gift subscriptions are currently unavailable to purchase, so there is no way to buy one at this time. Anthropic also has no date to share yet for when gift purchasing will be available again, which means you shouldn't count on it returning in time for a particular birthday or holiday. The unavailability covers every account, so it isn't something specific to yours.